To keep the stats from a Zoom Probe SDK network diagnostic alongside its final report, an application can accumulate them in an array as they arrive and hand back both together. The Zoom plugin's Comprehensive Network Diagnostic Pattern example does so by having the callback of `prober.startToDiagnose` append each `stats` object to `statsHistory`:

```javascript
(stats) => {
  statsHistory.push(stats);
}
```

The caller then receives `{ report, statsHistory }` as the result. The function that packages these steps is `runComprehensiveDiagnostic()`.